"I blocked these on Monday, so why does the key Priya made on Wednesday work?" asks the administrator of a car rental company's chatbot, which runs on Claude in Amazon Bedrock. He had attached a policy denying long-lived keys directly to a single IAM user.

The keys are long-term bearer tokens, also called Amazon Bedrock API keys. When the policy that blocks them is attached to one IAM user, it stops that user's tokens only. The Amazon Bedrock console creates a new IAM user for every long-term token, so a token generated there later belongs to a user the policy was never attached to.

For wider coverage, he can attach the policy as a service control policy (SCP) to a member account in AWS Organizations, which blocks the tokens of every IAM user in the account, new users included.